Priya, a backend developer, wrote tests for a login module first and watched them fail. Claude Code has now produced the implementation, and she wants to know what comes next and what result counts as success.

The test-driven development example in the appendix (Chapter 08) of Anthropic's guide "Scaling agentic coding across your organization" covers this moment as Step 4, the "green phase". Once Claude Code has generated the AuthSystem class, the developer runs the same test command again:

```
pytest tests/test_auth_system.py -v
```

The expected output is that all tests pass. Earlier in the example, this command fails with an ImportError or similar because no implementation exists yet. Running it a second time checks the generated code against tests that were written before it, so Priya reruns the command and looks for every test to pass.